**Troubleshooting: a Managed Agents outcome ended without `satisfied`**

This entry applies to Claude Managed Agents (beta) sessions started with `user.define_outcome`, in which a grader scores each iteration of the agent's work against your rubric. Start by reading `result` on the latest `span.outcome_evaluation_end` event.

**The result is `failed`.** The rubric and the task are fundamentally mismatched. One cause is contradiction, such as a description that requests an .xlsx workbook paired with a rubric that demands a CSV. The session goes `idle`. Compare the `description` with each criterion and fix the conflict before sending a new outcome. If the rubric needs rebuilding, draft a starter version from the task description with 5-10 concrete criteria on format, required content and minimum quality, then tune it.

**The result is `max_iterations_reached`.** The iteration cap was hit, and grading is over for this outcome. The agent may run one last revision before the session turns `idle`, and no grader cycle follows that revision. Wait for the session to go idle before you collect the deliverable.

**The result is `interrupted`, but the grader never ran.** This is expected. Any `user.interrupt` received while an outcome is active produces this result, whether or not evaluation had started.

**Code crashed while handling `interrupted`.** When the interrupt came before evaluation began, `outcome_evaluation_start_id` is `""`. Test for the empty string before using the field as a key.

**An interrupt produced no result at all.** Check whether the session was paused at its session budget. An interrupt sent during that pause is accepted but ignored, and the outcome stays active.